Whenever a regional library consortium adds a branch, someone clicks through screens to create a workspace for that branch's catalog assistant. The consortium's developer wants a pipeline to do it instead, under a role that manages workspaces and cannot run models. On Claude Platform on AWS, this AWS IAM policy grants a CI/CD role exactly that:

```json
{
  "Version": "2012-10-17",
  "Statement": [
    {
      "Effect": "Allow",
      "Action": [
        "aws-external-anthropic:CreateWorkspace",
        "aws-external-anthropic:GetWorkspace",
        "aws-external-anthropic:ListWorkspaces",
        "aws-external-anthropic:UpdateWorkspace",
        "aws-external-anthropic:ArchiveWorkspace"
      ],
      "Resource": "*"
    }
  ]
}
```

The five actions create, read, list, update and archive workspaces, and no inference permission is among them. The asterisk in `Resource` is deliberate. `CreateWorkspace` and `ListWorkspaces` are account-scoped operations, so narrowing the statement to a single workspace ARN would have no effect on those two actions.